An online furniture store generates product descriptions in large nightly runs. Its developer hard-coded the company's throughput ceilings into a config file months ago and suspects the numbers are stale.

Rate limit reports from the Admin API let the job read those limits directly. The Python SDK (releases from August 26, 2026 on) has one list for the organization and another for a single workspace:

```python
client.beta.organization.rate_limits.list(model="claude-opus-5-6")
client.beta.organization.workspaces.rate_limits.list("wrkspc_...")
```

The first call accepts the optional filters `model` and `group_type`; here it is narrowed to `claude-opus-5-6`. The second takes a workspace ID, so he can pass the workspace that the nightly job runs in. Both lists support pagination, so the code should iterate over them like other list endpoints and not assume that one response holds everything. An Admin API key in `ANTHROPIC_API_KEY` authenticates the default client.